Claude Tag is Anthropic's shared workspace agent. It lets human teams collaborate with agents in shared workspaces like Slack by tagging in Claude. Anthropic Deputy CISO Jason Clinton described it as new in his CISO guide to agentic AI, where he offered it as an example of a system service account, meaning a single-purpose, least-privilege identity with no human identity attached.